`client.Messages.NewStreaming` is the Anthropic Go SDK method that streams a Messages API response from Claude. It takes a context and an `anthropic.MessageNewParams` value, which carries the model, the token limit and the messages. The example below asks `claude-opus-5-6` for a haiku with `MaxTokens` set to 64000, and the call returns a stream of events.

```go
stream := client.Messages.NewStreaming(context.Background(), anthropic.MessageNewParams{
    Model:     "claude-opus-5-6",
    MaxTokens: 64000,
    Messages: []anthropic.MessageParam{
        anthropic.NewUserMessage(anthropic.NewTextBlock("Write a haiku")),
    },
})
```